An engineer is building an agent that migrates legacy database schemas with the Claude API. Each run is long, and a response that ends early means redoing a lot of work. He needs a sensible output ceiling.

For agentic work, `max_tokens`, the cap on response length, should be set to 64,000. The same number is the published starting point when effort, the parameter that scales thinking and tool-call depth, is at `xhigh` or `max`. Where a single cut-off attempt is costly, as in this migration, the value can go as high as the model's maximum output. Responses that large should be streamed.

One check comes before he commits the number. The Effort documentation has a part for each target model, and if it recommends a `max_tokens` value for the model he uses, that value replaces the 64,000.